**Briefing: how the proposal-builder skill handles thin discovery**

*Subject.* Proposal-builder is a skill in Anthropic's Small Business plugin, published in the GitHub repository anthropics/knowledge-work-plugins. Its discovery extraction reference tells Claude how to work from the information that a business owner gathered about a customer's job.

*Minimum input.* The bar for starting is low. Scrappy notes, sometimes just four lines typed on a phone, are treated as sufficient to begin. The reference judges that to be better than leaving the owner to write the proposal from scratch.

*Follow-up on scrappy notes.* After pulling out whatever the notes do say, Claude is to turn the missing items into direct questions. The list is restricted to the fewest questions that would let the price be real. Because the owner is replying on a phone, the reference asks for "Three questions, not a form." Its sample questions cover the square footage of the space, whether the existing ductwork is staying, and any known deadline.

*Rule for gaps.* Any missing piece of discovery information has exactly two permitted outcomes. Claude either asks the owner or states an assumption in writing. The reference rules out a third route.

*Claimed benefit of written assumptions.* The reference illustrates the second outcome with a sentence the customer reads in the proposal:

```
This quote assumes roof access by existing ladder. If a crane or lift is
required, add USD 1,800.
```

According to the reference, no pricing refinement has saved as much margin as that sentence, because what would have been a dispute becomes a line item agreed beforehand.